**Connected-tool plan tiers and the Claude Small Business plugin**

The Small Business plugin needs a Claude Pro, Max, Ultra, Team or Enterprise plan, and some of its features also depend on the plan held in a connected tool. Generating designs or staging sends may require a higher tier in that tool. When something isn't available, the skill (the set of task instructions Claude is following) says so and offers a workaround.